# How to Turn an Issue Into a Pull Request With Claude Code Action

These steps apply to a repository that runs Claude Code Action (anthropics/claude-code-action), the GitHub action through which Claude answers questions and changes code on issues and pull requests (PRs).

1. **Trigger the action on the issue.** Write a comment that includes the trigger phrase, `@claude` by default. The action also listens for assignment of an issue to a specific user.

2. **Put the details where Claude will read them.** Once triggered, the action gathers context by analyzing the issue or PR, the comments and any code changes. It then either answers a question or implements a change, posting updates at every step.

3. **Expect a new branch.** A trigger on an issue always creates a new branch for the work.

4. **Follow the link.** Claude creates commits on the branch and links back to a prefilled PR creation page. The documentation summarizes branch management this way: "Creates new PRs for human authors, pushes directly for Claude's own PRs".

5. **Request further changes on the PR.** While the PR is open, a trigger there always pushes directly to its existing branch. After the PR is closed, a trigger creates a new branch because the original is no longer active.

6. **Handle merges and rebases yourself.** Claude is instructed not to merge branches, rebase, or perform git operations other than pushing commits.